**Q: I assumed `slack_channel_id` in the Claude Tag API is always Slack's channel ID, but responses show values starting with `slch_`. What's going on?**

The name means two things, depending on where it appears. The same goes for `slack_workspace_id`. In the Claude Tag API (beta, Claude Enterprise only):

* As a query parameter, the value is Slack's own ID.
* In a request body or a response, the value is the `id` issued by the Claude Tag API: `slch_` for channels, `slws_` for workspaces.

To find Slack's own IDs in a body or response, look under `slack`, where they always sit: `slack.channel_id` and `slack.workspace_id`. So a `slack_channel_id` copied from a response doesn't belong in the query parameter of the same name.